Each period, Ingrid, the purchasing officer at a furniture design company, copies an estimate from her organization's Claude account into a payment approval form. The final charge keeps coming in somewhat higher than what she had approved, even when nobody changed any seats, and she has started padding the number by guesswork.

The estimate she copies is the "Projected total" on the Billing page of the company's Claude Team plan organization. That figure does not include taxes. Where taxes apply, the amount actually charged can therefore exceed the Projected total. Ingrid should treat the number as a pre-tax amount, label it that way on the approval form, and account for applicable taxes separately. Tax handling for Claude Team plans varies by region, as do pricing and currency, so she should not borrow a tax figure from an office in another country.